A warehouse coordinator has Slack but no Claude account. When she needs a figure that sits in BigQuery or a file from Google Drive, she messages an engineer and waits. Her manager assumes that she would need her own Claude login before an assistant could help.

She doesn't. With Claude Tag, which is Claude working in a team's Slack channels, the out-of-the-box behavior is that anyone in the paired Slack workspace can tag Claude, whether or not they have a Claude account. Claude Tag answers using the tools that the team has connected, such as Google Drive, BigQuery and GitHub. Once the company, on a Team or Enterprise plan, has paired its workspace and connected those tools, the coordinator tags Claude in a channel and asks her question.